**Getting page two of the external keys list**

*I tried `?page=2` on the Claude API's `/v1/organizations/external_keys` because I figured pages were numbered. Is that how it works?*

No, `page` doesn't take a page number. On the List External Keys endpoint (`GET /v1/organizations/external_keys`), the optional `page` query parameter expects a cursor. Each response carries a `next_page` value, an opaque string that you copy unchanged into the next request. In the command below, `$NEXT_PAGE` is a shell variable holding that value:

```bash
curl "https://api.anthropic.com/v1/organizations/external_keys?page=$NEXT_PAGE" \
    -H 'anthropic-version: 2026-10-21' \
    -H "Authorization: Bearer $ANTHROPIC_API_KEY"
```

Omit `page` on the first call. Repeat with each new cursor, and stop once `next_page` is null, which means no results remain.